`transcripts_expiry_days` and `review_expiry_days` are the only variables that feed the eleven lifecycle rules in the Enterprise Frontier Safeguards (EFS) Terraform file for a customer-held S3 bucket. Three rules read them: `anthropic-efs-transcripts-expiry`, `anthropic-efs-review-expiry` and `anthropic-efs-review-summaries-expiry`. The remaining eight have fixed settings. Keep the set as written, because a bucket that lacks a required rule or gains an expiry rule fails "Test setup" in the Claude Console or a later check. Leave `transcripts_expiry_days` at its default unless Anthropic gives you another number.